**My tool results have the right `tool_use_id` and content, yet the Claude API rejects them for computer actions. I thought the ID was all that mattered?**

For the `computer_toolset_20260801` toolset, the ID alone isn't sufficient. Each `tool_result` that answers a member tool, such as `left_click` or `screenshot`, has to include `"toolset_name": "computer"` as well:

```json
{
  "type": "tool_result",
  "tool_use_id": "toolu_01HqCF3nJ4Vzr8sTkPZ2wxYA",
  "toolset_name": "computer",
  "content": [{ "type": "text", "text": "OK" }]
}
```

Two mistakes get a result rejected: leaving the field out, and naming a toolset other than the one on the matching `tool_use` block. The simple fix is to copy `toolset_name` from each incoming call onto the result you build for it, which covers both cases.